**Debugging a slow Managed Agents session: how do I see each model call the agent makes in OpenTelemetry?**

*I want to know whether the time goes to model requests or to tools running on the API side. Is there an SDK option to expose them?*

Use API tracing for this. It covers the Managed Agents session and the agent's work within it, including model requests and the tools that the API runs, which are the two things you want to compare.

Tracing in the Anthropic SDK observes your side: the requests your code sends, such as session events. In Python, TypeScript, and Go it also covers tools run by the session tool runner or by a self-hosted sandbox's environment worker. With a self-hosted sandbox, your sandbox runs the tools, so those tool spans come from the SDK instead of the API.